**With the Common Room plugin, if I ask for accounts with buying signals, do I get the whole workspace or just mine? How do I switch?**

Just yours, by default. The plugin's `Me` context guide tells Claude to filter account research, prospecting and briefing results to the user's own segments unless the user asks for a broader view. Those segments come from the `Me` object, which represents the authenticated user, and match the "My Segments" tab in Common Room. The guide gives a pair of prompts to show the difference. "Show me accounts showing buying signals" is scoped to My Segments. "Show me all accounts in the workspace showing buying signals" removes the segment scope. Asking explicitly for the wider view is how you switch.